**Is this cluster ready to host Claude Managed Agents sandboxes?**

A workstation with `kubectl` older than 1.27, or `helm` older than version 3, does not meet the requirements for installing self-hosted Claude Managed Agents sandboxes on Kubernetes. The cluster falls short too if its network plugin (CNI) does not enforce NetworkPolicy, if its nodes cannot run gVisor, or if it lacks the component that creates the sandbox pods, which is the Agent Sandbox controller.